404 Not Found from the Compliance API is usually not worth retrying. If the error message names a resource, that usually means the resource was deleted or never existed, and the right step is to remove it from your processing queue. The word "usually" matters here: some Compliance API 404 responses are exceptions and mean something else.